Before clearing out two unused add-ons, Hana, an IT lead at a design agency on Claude Enterprise, wants to know what else disappears with them. The company owns the first, and she configured how it gets installed. A copywriter owns the second and has shared it with teammates.

Deleting a Plugin through the Plugins API's Delete Plugin endpoint (`DELETE /v1/organizations/plugins/{plugin_id}`) has side effects that depend on ownership. For the organization-owned Plugin, its installation settings are deleted along with it. For the member-owned Plugin, its shares are withdrawn and its owner no longer has it, so the copywriter loses the Plugin too. In both cases the deletion is permanent and covers every version the Plugin holds. Hana can therefore expect her configuration for the first Plugin to vanish, and she has reason to talk to the copywriter before deleting the second.